A raw `.yuv` file captured from the Zoom Video SDK contains pixel data and no header, so a player cannot learn the format from the file and must be told it explicitly. The Raw Video Capture example in the Zoom plugin of anthropics/knowledge-work-plugins plays such a file with FFplay, giving the frame size, the pixel format and the raw input type on the command line:

```cmd
ffplay -video_size 1280x720 -pixel_format yuv420p -f rawvideo video.yuv
```